**Q: Is there a way to test my Zoom Team Chat backend from the terminal before digging through browser dev tools?**

There is. The Team Chat runbook in the partner-built Zoom plugin, part of the GitHub repository anthropics/knowledge-work-plugins, recommends running backend curl probes before any browser debugging. Set a base URL with your own host and port, then call the config, bot token and channel list endpoints:

```bash
TEAM_CHAT_BASE_URL="http://YOUR_HOST:YOUR_PORT"

curl -sS "$TEAM_CHAT_BASE_URL/team-chat/api/config"
curl -sS -i "$TEAM_CHAT_BASE_URL/team-chat/api/bot/token"
curl -sS -i "$TEAM_CHAT_BASE_URL/team-chat/api/channel/list"
```

Replace `YOUR_HOST` and `YOUR_PORT` with your server's values. The second and third probes add the `-i` flag, while the config probe uses only `-sS`.